# Decision guide: Unified Claude and `desktopHome` on third-party deployments of Claude Desktop

These questions are for administrators of third-party (3P) deployments adopting Claude Desktop v5.1231.0 (2026-11-10).

**Is only Code on, and should it stay that way?**
Set `desktopHome` to `off` wherever your settings come from. Where only Code was on and the setting was left unset, the date that Unified Claude turned on depended on the version:

| Version | Unified Claude start time with `desktopHome` unset |
|---|---|
| 4.4212.0 to 4.23118.1 | 12:00 PM PT on November 10 |
| 5.1231.0 | 12:00 PM PT on December 17, 2026 |

**Do you configure the app in the Setup window?**
Starting 12:00 PM PT on November 10, 2026, the Chat, Cowork and Advanced file analysis switches were removed from it. Use the Unified Claude switch, which replaced them and sets `desktopHome`.

**Do you want to tell people about the change inside the app?**
The release added `organizationAnnouncement`, a closable message shown as a card on the start screen or as a dialog. It reappears when its `id` changes, or when its text changes if there is no `id`. Update all devices before placing it in a device profile.

**Are you also copying Cowork work with `claudeAiImport.automatic3pImport`?**
From v5.1231.0 the import kept the descriptions and folders of Cowork projects and the folders of Cowork sessions. It connected the folders again without asking the person, which let Cowork read and change their files as before the move. Copies made by earlier versions did not get these back, so the version that performs the copy decides the result.